Ultrareview does not start while an organization has the **Allow self-hosted environments** setting turned on: Claude Code refuses to launch it. That setting, on the **Cloud environments** admin page, is how an Owner enables self-hosted environments, the public beta that lets Team and Enterprise organizations run cloud sessions on their own infrastructure. Take this limitation into account before planning a rollout.